A communications manager pastes the same review checklist into a chat with Claude every week. Her drafts arrive as text, files, and links, and she wants to see the evidence behind each judgment.

The sample prompt for a reusable QA check in Anthropic's Education Report "How people check Claude's work" fits this need, because it asks Claude for a skill instead of chat text:

```
Deliver the check as a skill, not as text in the chat. The skill should accept a draft as pasted text, a file, or a doc link, run every question in order, and quote the exact lines in the draft that decide each one.
```

The prompt also directs the check at four kinds of problems: wrong facts or numbers, reasoning or claims she couldn't defend if challenged, context the reader needs that isn't on the page, and a tone that won't land with the audience. A skill made this way is reusable and can be shared with colleagues.